**Q: `creator_subject` vs. `creator_issuer` in self-hosted Claude Managed Agents headers: what values do I get? And for API key sessions?**

Both are sources for `inference.headers`, the map of headers that the server adds to model calls, and you reference them as `{ from: creator_subject }` and `{ from: creator_issuer }`.

`creator_subject` carries the single sign-on subject of whoever created the session. `creator_issuer` carries the `issuer_url` of that creator's identity provider.

A session created with the server API key gets fixed labels instead: `server` for `creator_subject` and `cma` for `creator_issuer`. Expect these headers at your own model gateway, since the server omits them from calls to an inference provider's own hostname.